A parcel-tracking assistant signs up couriers through a job queue that retries on timeout. After a slow afternoon, one courier company has three registrations with Anthropic, although every attempt carried the same customer number.

Those registrations are user profiles, the Claude API records that identify each end customer's traffic. `POST /v1/user_profiles` isn't idempotent, so each call creates another user profile. A matching `reference_id` changes nothing: that field holds your own stable ID for the end customer and doesn't have to be unique.

The worker should check the customer record first and create a user profile only when no ID is stored. With the Python SDK:

```python
client = anthropic.Anthropic()

profile = client.user_profiles.create(
    external_user_details={"reference_id": "courier-4417"},
)

print(profile.id)
```

Save the opaque `uprof_` ID that comes back on the courier's record, and reuse it for that courier's requests.